**Downloading an hour of Claude Tag's outbound requests**

To see which outbound requests Claude sent through Agent Proxy during a given hour, an Owner of the Claude organization picks the date and hour and downloads a JSON file. Treat the file as incomplete. It is produced on a best-effort basis, leaves out some Git and MCP traffic, and can omit other requests that went through, so absence from the file is no proof that a request never happened. The download is on the Network events tab of Claude Tag's Activity page in admin settings.